A school district has an old desktop program for attendance with no way to import files, so a developer built an agent that types and clicks the records in. One deployment calls the Claude API and another runs on Amazon Bedrock. Both broke when the model changed from Claude Haiku 4.5 to Claude Haiku 5.5.

The agent's requests still name the tool version `computer_20250124`. Claude Haiku 5.5 returns an error for that version, which is a breaking change from Claude Haiku 4.5.

The replacement is `computer_toolset_20260801`. On Amazon Bedrock there is a second choice, since `computer_20251124` also works there.

| Tool identifier | On Claude Haiku 5.5 |
| --- | --- |
| `computer_20250124` | Returns an error |
| `computer_toolset_20260801` | The replacement |
| `computer_20251124` | Also works on Amazon Bedrock |

Both deployments need `computer_20250124` removed.